Two classifiers built on the Claude API can reach identical accuracy while erring in opposite ways, one missing real positives and the other raising false alarms on negatives. A lone accuracy number cannot show which is which. For a classification-style eval that has both positives and negatives, Claude Platform's eval health checklist therefore favors reporting how trustworthy the positive calls are, how many true positives are caught and how many true negatives are left alone: precision, recall and specificity.